Five entries, covering autoplay, camera, microphone, display capture and geolocation, are listed for the frame that hosts an agent's co-browsing view in the customer support example of the Zoom plugin from anthropics/knowledge-work-plugins. Each entry ends in `*` and a semicolon. They sit in `agent-portal.html`, on the Zoom Cobrowse iframe `cobrowse-frame`, as the value of its `allow` attribute:

```html
allow="autoplay *; camera *; microphone *; display-capture *; geolocation *;"
```